**Q: Hi! I've got a camera toggle planned, but I'd also love a camera picker, backgrounds and maybe snapshots. What does the Zoom Video SDK for Web give me, and can I check support first?**

All of that lives on the `Stream` returned by `client.getMediaStream()`. The Zoom plugin's navigation guide lists `startVideo(options?)` and `stopVideo()` for the toggle, and `getCameraList()`, `getActiveCamera()` and `switchCamera(cameraId)` for a picker. Other video functions include `updateVirtualBackgroundImage(img)`, `mirrorVideo(enable)`, `spotlightVideo(userId)` and `screenshotVideo(userId?)`, which returns `Promise<Blob>`.

Capability checks are there too. `isSupportHDVideo()`, `isSupportMultipleVideos()` and `isSupportVirtualBackground()` return booleans, `getVideoMaxQuality()` returns a `VideoQuality`, and `getMaxRenderableVideos()` returns a number.